Marcus owns a small research office's organization in Claude for Government. Setup has stalled, and he doesn't know whether to fix something himself, email the administrator above him, or contact Anthropic.

He can get the answer from the **Readiness** page, under **Settings > Readiness** in the organization admin portal. On that checklist, the first unfinished required step explains why it is blocked and then does one of two things. It may offer a button that takes Marcus to the page where the fix is made. Otherwise it names who the step is waiting on, with a label such as **Waiting on Anthropic** or **Waiting on your tenant admin**. A button tells Marcus where to go next, and a label tells him whom to ask. Adding credits, for example, is something only Anthropic can do, while only a tenant administrator can change a spend cap.